**Worked example: reporting a gap between production and the ERP**

Anthropic's Claude for Manufacturing plugin includes a shared guidance file, `absent-is-not-zero.md`, that shows its skills how to word a data finding. One of its made-up illustrations compares a production export with the ERP (enterprise resource planning system) on a set of work orders.

*The situation.* There are 447 work orders. The two systems agree on 412 and differ on 35.

*The weak report.* A skill could write "35 mismatches found." The file calls that statement true and useless.

*The report the file holds up as good:*

> "Production and the ERP agree on 412 of 447 work orders. The other 35 are all from 1–3 September, which the production export does not cover yet — so this is a window gap, not a data problem. Re-run after tonight's export."

*What it does.* The wording gives the number that agrees, traces the remainder to dates outside the export's window (the span of time that the export covers), labels the cause, and names the next step. This follows the "Saying it well" guidance in the same file: a plant person does not need the mechanism behind a data problem, only which numbers to trust and what to go fix.

*A related rule.* The file also states that a window which does not cover an event is not evidence about that event, and it tells skills not to reason from adjacent data as though it were the event. In this example, the production export does not yet reach 1–3 September, so the advice is to re-run once the next export arrives.